`us-docker.pkg.dev/anthropic-public-registry/images/mcp-proxy` is the container image for the proxy in the Claude Platform MCP tunnels quickstart (research preview). The Docker Compose file pins it by sha256 digest under the `mcp-proxy` service. That service has two read-only mounts: the proxy config appears at `/etc/mcp-gateway/config.yaml`, and the certificate directory `./data` appears at `/data`.

```yaml
services:
  mcp-proxy:
    image: us-docker.pkg.dev/anthropic-public-registry/images/mcp-proxy@sha256:d243d30642d39857a0579e465cb3b9bf3ae7c1141e83143bb6856777a31467a5
    volumes:
      - ./config/mcp-proxy.yaml:/etc/mcp-gateway/config.yaml:ro
      - ./data:/data:ro
    restart: unless-stopped
```